For its quarterly estimate, the tax-season-organizer skill in Anthropic's Small Business plugin starts from a Profit & Loss (P&L) report. It pulls the report from whichever ledger is connected, treating MYOB, NetSuite, QuickBooks, Xero and Zoho Books as peers, for the span from January 1 of the current year through the last day of the most recently completed quarter. It captures gross revenue, total expenses and net ordinary income, which is revenue minus expenses. With no ledger connected, Claude asks the user to upload a P&L as CSV or paste the key numbers.